**Q: I assumed destroying an `anthropic_workspace` just archives it, so I can restore it later. True?**

It archives the workspace, but the archive is permanent, and the workspace's Developer API keys are archived with it. With the Anthropic Terraform provider, `terraform destroy` has these effects:

| Resource | Result |
| --- | --- |
| `anthropic_workspace` | Permanently archived, with its Developer API keys |
| `anthropic_service_account` | Permanently archived, with its service account keys |
| `anthropic_federation_issuer` | Permanently archived |
| `anthropic_federation_rule` | Permanently archived |
| `anthropic_telemetry_destination` | Deleted |

Some provider resources have deletion protection, which is on by default. While it is on for a resource, the destroy stops with an error rather than producing the result listed.